**The unedited replay as a detector**

The unedited replay in the `drop_block_probe.py` self-test resends a freshly minted `thinking` block with its history intact, so the Claude API should drop nothing. This Python probe targets preserved-thinking models, such as Claude Mythos 5.1, where blocks must match their original conversation. If a drop is reported anyway, the run should stop: a component in the probe's path, perhaps a proxy, SDK middleware or a serializer, is already editing history. That discovery counts as the first prefix-break finding.